Elena writes internal runbooks for a game studio's platform team. For the page about the bucket that receives inference data from Anthropic, she needs the exact names under which Terraform reports its condition.

In the Anthropic Terraform provider (public beta), the `anthropic_beta_external_storage` data source describes External Storage, a bucket in the organization's own cloud account. Its `status` attribute has four nested read-only attributes: `active`, `available`, `draining` and `pending_configuration`.

The first three each contain `healthy`, whether the bucket passed its latest recorded check, and `last_checked_at`, when that check ran, in RFC 3339. `healthy` can stay `true` after the bucket stops working, so Elena's runbook shouldn't use it for monitoring. `status.draining` also has `removal_started`, which is true once a delete has started a removal that can't be undone.